**Where a Claude-made widget keeps what you enter**

A custom Home Screen widget that Claude builds in Claude for iOS (in beta on Pro, Max, and Ultra) often holds values that its owner enters: counts, streaks, lists. These values are stored on the iPhone or iPad where they were entered. They don't sync to other devices, and device backups leave them out. Local storage does not mean the values never leave the device, because a widget can send them to Claude, to a connected app, or to a site that you allowed.

The events that erase this data fall into four groups.

*Session and device events.* The data goes when you sign out of Claude or your session ends, for example by expiring or through Log out of all devices. Deleting the Claude app, moving to a new device, and deleting the widget or its artifact have the same result.

*Account switches.* Changing to another account or organization erases the data only for widgets that use a connected app or your location, or that get content from a scheduled task or a chat. Other widgets hold on to it until you switch back.

*Lost app access.* Disconnecting or turning off an app that the widget uses clears the data, and so does taking back the widget's access to an app. When the app is used by the widget's scheduled task, disconnecting or turning it off clears the data only if Claude listed that app in the widget.

*Certain edits.* A change requested from Claude wipes the data if it adds a site or more access, or if it removes a connected app, your location, Claude, or content from a scheduled task or a chat.